A bakery keeps its website in a GitHub repository, and the owner wants two helpers: one that proofreads the menu pages and another that commits seasonal price changes. The developer wonders whether the proofreader could alter the site by accident.

It could, if its token permits writing. When a Claude Managed Agents (beta) session mounts a GitHub repository, code in the sandbox can use the repository's token to fetch from and push to that repository, and this lasts for the whole session. The token's permissions therefore set the limit. Use a fine-grained GitHub token carrying the minimum permissions for the job. The proofreading agent never pushes, so its token should have no write access. The price-updating agent must push, which is the one case where granting write access is appropriate.